**Half the hard tier in our eval for a Claude app is written like a riddle: buried requirements, odd phrasing, double negatives. Scores there are low, so it's discriminating well, right?**

Low scores on those cases tell you something other than what you wanted to learn. A case that looks hard only because it is worded obscurely is a defect in the eval, since its score measures how well the model deciphers the prompt. Difficulty should come from the problem itself.

Rewrite each riddle so that the problem is stated plainly, with the requirements easy to find and the double negatives removed. If a case is still hard after that, the difficulty is real and the case belongs in your hard tier. If it becomes easy, the wording was what made it hard.